**The Databricks plugin for Claude**

The Databricks plugin is listed in the Claude plugin marketplace as a set of Databricks skills. Its listing names eight areas that those skills cover: the CLI, Apps, Lakebase, Model Serving, Lakeflow Jobs, Spark Declarative Pipelines, Declarative Automation Bundles (abbreviated DABs), and classic-to-serverless migration. Besides skills such as `databricks-apps` and `databricks-ai-runtime`, the plugin includes two slash commands, `/doctor` and `/setup`, and three hooks.